In its second step, gathering context, the write-spec skill of Anthropic's product-management plugin tells Claude to ask about five topics. They are the user problem, the target users, success metrics, constraints (technical, timeline, regulatory and dependencies) and prior art, meaning earlier attempts or existing solutions. The skill says to be conversational, to ask the most important questions first and fill gaps along the way, and not to dump all questions at once.